Claude in Slack may still open a page on a host that an admin blocked in a Claude Tag bundle. In an Anthropic-hosted environment, this happens when Claude uses its fetch tool, since a domain block doesn't apply to those pages. The control that does apply belongs to the environment the channel's sessions use. Setting its network access to a level lower than **Full access**, with the host excluded, stops the fetch tool from reaching it in new sessions.